**My Swift prototype works great with an API key passed to `ClaudeLanguageModel`. It's compiled into the app, so nobody can see it, right? Can I release it like this?**

No. Anyone can extract the key from a shipped app and send requests that are billed to your account. In the Claude for Foundation Models Swift package (beta), the `.apiKey` auth mode is meant for development only. It takes a Developer API key scoped to one workspace:

```swift
ClaudeLanguageModel(name: .sonnet5, auth: .apiKey("YOUR_API_KEY"))
```

Before release, move to one of the two shipping options. App Attest (`.appAttest`) has each installation prove it is a genuine build of your app, with no back end to run. A proxy (`.proxied`) adds the credential on your own server.